**`session_id`, `api_key_id`, `operation` and `created_at_*` filters for memory history**

These filters belong to ListMemoryVersions (`GET /v1/memory_stores/{memory_store_id}/memory_versions`), which lists the change snapshots of a memory store in Claude Managed Agents (beta).

- `session_id` keeps versions tied to one session.
- `api_key_id` keeps versions tied to one API key.
- `operation` selects a kind of change: `created`, `modified` or `deleted`.
- `created_at_gte` sets the lower edge of a time window.
- `created_at_lte` sets the upper edge.

A `memory_id` filter is available too. Results are ordered newest-first, and the endpoint takes the `agent-memory-2026-07-22` beta header.